**Brevo in the Claude marketplace**

Brevo is a plugin listed in the Claude marketplace at claude.com/marketplace/plugins/brevo. It connects a user's Brevo account to Claude, and its listing carries the tagline "Analyze campaigns, know your audience and create drafts". The three parts of that tagline correspond to the three kinds of work that the listing describes.

Analysis comes first. According to the listing, a user who connects Brevo to Claude can examine how email campaigns performed and review the results of A/B tests.

Audience work is the second kind. The same connection lets the user look up contacts and explore audience segments. The listing says that the analysis and the audience work both happen in plain language, without the user leaving the conversation.

Drafting is the third. Claude can generate HTML email templates, draft email campaigns and draft SMS campaigns. What it produces is saved directly to the user's Brevo account, where the user reviews it before sending.

Behind these abilities is a set of 21 tools, the named operations that the plugin makes available to Claude. They cover the account, senders, contacts, attributes, lists, segments, email campaigns, A/B test analytics, SMS campaigns and templates.

On eligibility, the listing states that the plugin is "Available on all Brevo plans."